Contextual BM25 hybrid search combines contextual embeddings (chunks embedded with added context) with Elasticsearch BM25 search. In the Claude Cookbook guide "Enhancing RAG with contextual retrieval" (September 13, 2024), its printed evaluation over 248 codebase queries showed Pass@5 of 88.86%, Pass@10 of 92.31% and Pass@20 of 95.23%. Pass@k measures whether the correct "golden" chunk is among the first k results. The guide's prose gave 93.21% for hybrid Pass@10, a figure that does not match the printed output.